**Q: My `CLAUDE.md` says to leave the `vendor/` folder alone. The main Claude Code conversation respects that, but when work goes to the Explore agent, it digs through the folder anyway. Why?**

Explore and Plan, two subagents built into Claude Code, skip `CLAUDE.md` at startup. The rule about `vendor/` reached your main conversation but was not loaded when Explore started.

Restate the instruction in the delegating prompt, meaning the prompt that hands the task to the agent. For example: "Use Explore to find where sessions are created, and leave the `vendor/` folder alone." Do the same for Plan. Custom subagents behave differently: they load `CLAUDE.md` the way the main conversation does, unless `omitClaudeMd` is set in their definition.